**Which session and folder did this event come from?**

Amara runs many agent sessions on one server and keeps a global variable to remember which session and directory each event belongs to. With hooks in the TypeScript Agent SDK, which are callbacks tied to agent events, that information comes with the event. Every hook input type extends `BaseHookInput`:

```typescript
type BaseHookInput = {
  session_id: string;
  transcript_path: string;
  cwd: string;
  prompt_id?: string;
  permission_mode?: string;
  effort?: { level: string };
  model?: string;
  context_window?: { context_window_size: number };
  agent_id?: string;
  agent_type?: string;
};
```

Three strings are always there: `session_id`, `transcript_path` and `cwd`. They replace her global variable. The other seven fields are optional, so her code checks for them before use, for example with `input.effort?.level` or `input.context_window?.context_window_size`. The `prompt_id` field requires Claude Code v2.1.196 or later and is absent until the first user input.